Anti-hallucination methods for Claude, whether written into a prompt or run as a check afterward, reduce errors without ending them. A hallucination is text that is factually incorrect or inconsistent with the given context. Techniques such as quote extraction, citations and best-of-N verification make such text significantly less common, yet some can still get through. For that reason a developer should always validate critical information in Claude's output, with particular attention wherever a high-stakes decision depends on it.